Skills in Claude extend what Claude can do by giving it access to specialized knowledge and workflows. They are available to users on the Free, Pro, Max, Ultra, Team, and Enterprise plans, and they require code execution to be enabled. Skills are also available in Claude Code. For developers, skills are in beta for all API users who use the code execution tool.